"As you can see above, the disk is nearly full," the agent wrote, but the user of this home-server management app saw nothing above. The app hides tool output, and Claude Fable 5.1 had run a command to "show" results the interface never displays.

The model needs to be told. Each time the app returns tool output that its UI hides, it follows that message with a turn-scoped system message: a `role: "system"` entry in `messages` that the API clears once a later user message exists. The feature is in beta and needs the `mid-conversation-system-clear-at-2026-08-21` header.

```json
{
  "role": "system",
  "clear_at": "next_user_message",
  "content": "Only you see that command's output — the user's terminal shows at most a few lines of it. If the user needs to read any of it, put it in your reply."
}
```

Earlier copies stay in the array unchanged.